**Is there a way for my app to ask the Claude API what Claude Sonnet 5.5 supports, rather than me reading a web page?**

There is: the Models API. It lets you query the limits and capabilities of Claude Sonnet 5.5 programmatically, so your code can look them up for itself. On the Claude API the model's ID is `claude-sonnet-5-5`. This suits something like a startup check or an admin screen that reports on the model in use. For reference, the published limits of Claude Sonnet 5.5 are a 1M-token context window and a 128K-token max output on the synchronous Messages API.